Something odd keeps happening in Hana's travel assistant: asked about next week's conditions, it fetches today's weather or fetches nothing. Both of her functions are labelled "Gets weather." The fix lies in the `description` field of each tool definition on the Claude API. Claude reads the description to decide whether to call a tool, and vague descriptions are the number one reason agents misfire or ignore tools available to them. Hana should make each one specific about what it returns:

```typescript
// get_weather
description: "Get today's current weather for a city."

// get_forecast
description: "Get the weather forecast for the next few days for a city."
```

With these two descriptions and a prompt asking about today and the next few days in Denver, `claude-sonnet-5` matches each part of the question to the right tool, calling `get_weather` and `get_forecast` in the same turn or one after the other.